**Stopping a colors mod, by where it came from**

Stopping a Claude Code mod from coloring the Desktop app's Code tab takes a different action for each origin:

- Claude wrote it: find the mods folder of the session in which Claude wrote it, and move the mod's directory out.
- You saved it under `~/.claude/skills/` (for example `~/.claude/skills/paper/`): move the directory to any place outside that path.
- You installed it: disable or uninstall its plugin in the Desktop app under **Manage plugins**. Without that entry, a marketplace plugin can be disabled or uninstalled from the shell, provided you have the CLI.